Hana, a financial analyst, had IT restore her pre-update Claude history in Excel on Windows. She has since built new skills and held several useful conversations, and now she wants the setup returned to how it was before the restore.

Claude for M365 allows an administrator to undo the swap, the step that put the earlier storage folders in place of the current ones. Undoing it removes the earlier chats and skills from the add-in again, and it also removes whatever Hana created or changed while the earlier store was active. That work can't always be put back.

Before IT touches any folder, Hana downloads the transcripts she needs with **⋮ > Download Transcript**. She also saves each skill with **Save to claude.ai** in the **Skills** menu, where that option is offered; a skill saved to claude.ai stays there after the undo.